**Q: My SessionStart hooks are slow. Does `claude --resume` still make me stare at nothing until they finish?**

No, not on Claude Code 2.1.268 or later. The September 10, 2026 release improved both `--continue` and `--resume`: the conversation appears immediately instead of waiting for SessionStart hooks. The same improvement stopped the first message from re-reading the whole transcript.

```
claude --continue
claude --resume
```

If you still see the conversation held back until your hooks complete, run `claude --version` and check whether you are on a release older than 2.1.268.